Projecting costs in a three-statement model can be reduced to one multiplication per line: Net Revenue times a percentage assumed for that line. Cost of Revenue, S&M (sales and marketing), G&A (general and administrative), R&D (research and development) and SBC (stock-based compensation) are all forecast this way, for example `R&D (Forecast) = Net Revenue × R&D % Assumption`. The approach is the percent-of-Net-Revenue method prescribed by `formulas.md` for the 3-statement-model skill in the model-builder plugin of Anthropic's anthropics/financial-services repository.